A bakery chain's cost-allocation job throws an error on certain rows of the usage report from the legacy Usage and Cost API. It expects every row to name a key or a person, and these rows have neither. They appeared after an ingredient-ordering agent on Claude Managed Agents (beta) began running through a deployment.

Those empty fields are expected. When a session is started by a deployment or with a workspace key, its usage is reported under `service_account_id`, the ID of an Anthropic-managed service account in the form `svac_...`. For this usage, `api_key_id` and `account_id` are both `null`.

The fix is to group the report by `service_account_id` to capture these sessions and to let the job accept `null` in the other two fields. `account_id` is filled for sessions started in the Console or with a personal key scoped to a single workspace.